A response that says "drift was checked" and shows no limit has not shown its work, whereas "UCL 0.00207, no point beyond, no run rule fired" proves that the check took place. For that reason a clean result still carries five rows in the figures block: centreline, upper control limit (UCL), lower control limit (LCL), basis, and the run rule together with its outcome. The basis states individuals or X-bar, n points and which runs. This requirement covers the SPC drift check in the root-cause-capa skill of Anthropic's Claude for Manufacturing plugin.